**Decision guide: Does ICP MCP fit the task?**

ICP MCP is the Internet Computer (ICP) integration for Claude. Four questions, each drawn from what its Claude marketplace listing says, help decide whether it suits a given job.

**1. Is the task a financial transaction?**
If so, ICP MCP is the wrong choice. The listing states: "Financial transactions are unsupported."

**2. Does the task involve an app that already exists?**
In that case, check whether the app has enabled agent access. The listing's wording is "Existing apps must explicitly enable agent access," so the step belongs to the app.

**3. Is the task one of the listed kinds of work?**
The listing says that a conversation can be used to discover apps and their services, to query app data, to make authorized updates, and to create and deploy new ICP apps.

**4. Should Claude act as the user?**
That is how the integration works. Through Internet Identity, Claude acts on behalf of the user, under that user's app-specific identity.

When the answers line up, Claude has these 12 tools from ICP MCP to work with:

- `candid_syntax_guide`
- `canister_query`
- `canister_update_call`
- `get_app_principal`
- `get_canister_api_doc`
- `get_canister_candid`
- `get_canister_oql_schema`
- `icp_deploy`
- `icp_deploy_upload`
- `icp_oql_guide`
- `list_app_accounts`
- `open_app`

As an example, a request to query data in an existing app that has enabled agent access falls within the listed abilities, while a financial transaction in the same app remains unsupported.